The Compliance API's Delete code artifact endpoint covers content that Delete chat leaves in place. When a claude.ai chat in a Claude Enterprise organization is deleted, two groups of code artifacts are untouched: those Claude created in the chat, and those a user created by sharing content from the chat. Neither group is removed as a side effect, so they have to be deleted separately through Delete code artifact. As with every successful Compliance API delete, the result is permanent and has no recovery window.